**Q: My understanding is that the slack-messaging skill only matters at the moment a message actually gets sent. Is that right?**

No, its scope is wider. The slack-messaging skill, part of the partner-built Slack plugin in the anthropics/knowledge-work-plugins repository, says to apply it whenever composing, drafting or helping the user write a Slack message. It names three tools as included cases: `slack_send_message`, `slack_send_message_draft` and `slack_create_canvas`. So preparing a draft or creating a canvas falls under the skill just as sending does, and so does helping a user word a Slack message. The three tools are introduced with "including", so they are not the only situations covered.